A coding club organizer has the talking assistant working on every member's laptop and needs ideas for what the group could build next. The ElevenLabs <> Claude cookbook in the anthropics/claude-cookbooks repository, which combines ElevenLabs speech processing with Claude's responses, suggests six projects for developers who are already comfortable with its voice assistant:

- **Meeting Note-Taker**, which transcribes meetings and has Claude summarize them.
- **Language Learning Tutor**, for conversation practice with real-time feedback.
- **Interactive Storyteller**, a choose-your-own-adventure game narrated by Claude.
- **Hands-Free Coding Assistant**, for describing code changes, bugs or features aloud.
- **Voice-Activated Smart Home**, a conversational way to control home devices.
- **Personal Voice Journal**, a daily journal kept by speaking.

The cookbook presents these as projects to build, so the organizer can let each member pick one and start from what the voice assistant taught them.